**We already send `compact-2026-01-12`. Does that cover clearing old tool results too?**

*Our Claude API agent has compaction working, so I assumed the same beta gets us context editing.*

It doesn't, because these are two separate features. Compaction summarizes a long transcript, and it uses the type `compact_20260112` with the beta `compact-2026-01-12`. Context editing prunes: stale tool results or thinking blocks are removed, and nothing is written in their place. Neither compaction identifier belongs to context editing. Context editing is a beta of its own, `context-management-2025-06-27`, and its strategy types are `clear_tool_uses_20250919` and `clear_thinking_20251015`. Pick compaction when you want a summary of what came before, and pick context editing when the old content can simply go.